**Revoking a Claude sign-in from a public client. Can't find `connection_id` in my token response. What do I send?**

Send `token`. For signing in with Claude (a Beta Service), a sign-in has no user profile and its token response has no `connection_id`, so the revocation request identifies what to revoke by a token instead.

A public client, meaning one that sends no client assertion, sends only two parameters: `client_id` and `token`. If a public client sends `connection_id` or `user_profile_id`, the revocation endpoint returns `unauthorized_client`. The fix for that error is to drop those parameters and send `token` with your `client_id`.